**`app.Run`, `allowedOrigins` and `allowedHosts` in the C# MCP example**

These three values control where the C# example server in the Model Context Protocol (MCP) authorization tutorial (protocol revision 2026-07-28) listens and which requests it accepts. To deploy beyond localhost, give `app.Run` the address to listen on and update both lists. Entries in `allowedOrigins` include the scheme, while entries in `allowedHosts` have no scheme or port.

```csharp
string[] allowedOrigins = ["https://mcp.example.com"];
var allowedHosts = "mcp.example.com";

app.Run("http://0.0.0.0:3000");
```